**Enforcing read-only mode in a Claude agent**

An agent built on the Claude API that must not modify files in read-only mode needs that limit implemented in its tool-running code. Telling Claude about the mode is not enough, because an instruction carries no guarantee of being followed. This is true even of the operator-level channel for mid-conversation instructions, the `role: "system"` message that an application can append on Claude models that accept system messages.